**Odd result in testing: two `claude-opus-5-5` requests were declined, both with default fallbacks on, and only one got an answer. Why the difference?**

The category of the decline decides it. In the Anthropic C# SDK, `Fallbacks = new Default()` with `Betas = ["server-side-fallback-2026-07-01"]` turns on the beta server-side refusal fallback, documented only for the Claude API and Claude Models on Google Cloud (Anthropic managed). When the decline's category has a recommended fallback model, that model re-serves the request inside the same call. In every other category the refusal stands.

So one rescued and one refused is consistent with the design. Keep a branch for the refusals that remain:

```csharp
if (response.StopReason == "refusal" && response.StopDetails is { } details)
{
    Console.WriteLine($"Still refused: {details.Category?.Raw()}");
}
```